**Q: I'm browsing Anthropic's healthcare repo on GitHub. What is icd10-cm-skill for, and when does it get used?**

The icd10-cm-skill belongs to Anthropic's Claude for Healthcare plugin and lives in the anthropics/healthcare repository at `plugins/healthcare/skills/icd10-cm/SKILL.md`. It takes a clinical note and extracts the billable ICD-10-CM diagnosis codes for that encounter, building the claim the way a professional coder would.

Its description lists the requests that call for it: "code this encounter", "assign ICD-10 codes", "what diagnosis codes apply" and "code this chart". It also applies more generally whenever clinical documentation has to be turned into claim-ready diagnosis codes, even if the user doesn't use one of those phrases.